Getting a privacy policy drift check every week is up to the user to arrange. A recurring entry in a calendar, task manager or CI system serves as the prompt to run this command:

```
/privacy-legal:policy-monitor
```

The reminder is needed because automatic scheduled runs depend on a scheduled-tasks integration that does not ship with the privacy-legal plugin from anthropics/claude-for-legal. The weekly cadence is the one recommended by the plugin's policy-monitor skill.